`server.max_connections` (`CMA_SERVER__MAX_CONNECTIONS`) caps how many connections a self-hosted Claude Managed Agents server holds open at once on `server.addr`, its listen address. The default, `0`, means no limit. Once the cap is reached, a new connection waits until another one closes or until its client gives up. Event streams, worker polls, and health probes all count toward the cap. On Kubernetes, a pod whose probes wait too long is restarted by the kubelet.